Devon has just turned Claude's JSON reply into an agent file for his Claude Code plugin and is tempted to commit it immediately. A teammate asks whether he has checked it. The AI-Assisted Agent Generation Template in the plugin-dev plugin (anthropics/claude-plugins-official) says to always validate generated agents, and it separates two checks. One concerns structure and uses a script. The other concerns triggering, that is, whether the agent activates when it should, and is done by testing with realistic invocation phrasings.

```bash
# Validate structure
./scripts/validate-agent.sh agents/your-agent.md

# Check triggering works
# Test with realistic invocation phrasings
```

Devon swaps `agents/your-agent.md` for the path of his own file and runs the script. For the second check he tries the kinds of sentences his teammates would really type and watches whether the agent is invoked.